**One gateway still on the old release? Wait.**

Imagine several egress gateways in a self-hosted Claude Managed Agents deployment, with one not yet upgraded. Replacing an affected credential now could expose its new value too, so finish all the gateways first. The credentials in question are those that code in a sandbox could read: type `environment_variable`, with a value that ends in `%2` or contains `%25`. The old value stays valid until you replace it.